A developer who knows that Claude Fable 5.1 is `claude-fable-5-1` on the Claude API may still need to understand how such identifiers work in general, and how aliases and pinned snapshots fit in. Claude Platform covers these three topics on one page, titled "Model IDs and versioning" and available at https://platform.claude.com/docs/en/about-claude/models/model-ids-and-versions.